**Q: How do the k12-teacher-skills rubrics differ for math, science and social studies?**

The rubrics in Anthropic's k12-teacher-skills repository branch by subject, because discipline-specific instructional models are one of the commitments in their Pedagogy criteria. Math rubrics measure full standards coverage and student discourse. Science rubrics require inquiry, writing and quantitative reasoning. Social studies rubrics focus on sourcing and argumentation.

For lesson plans, the subject criteria are kept in separate files, including `math.csv`, `science.csv` and `social_studies.csv`. They extend the core criteria in `shared.csv`, which is applied first. English language arts has its own file, `ela.csv`.